# Worked example: choosing parameters for two Claude API agents

A team runs two tool-using agents on the Claude API. One tidies a code repository every day. The other prepares a database migration, where a mistake would cost more than the tokens spent avoiding it.

**Thinking.** The team wants Claude to decide for itself when to think and how much, so both agents use adaptive thinking. In this mode Claude sets the thinking depth request by request, and the team has no token budget to adjust for either job. Both agents make several tool calls in a run, and adaptive thinking means that Claude interleaves its thinking between those calls automatically. The migration agent, for example, can think after a tool returns the schema and before it issues the next call.

**Effort.** The agents differ on effort, the `output_config` setting that weighs thoroughness against token efficiency. For the daily cleanup, the team picks `medium`, which often strikes a favorable balance:

```
thinking: {type: "adaptive"}
output_config: {effort: "medium"}
```

For the migration, correctness matters more than cost, and that is the condition for choosing `max`:

```
thinking: {type: "adaptive"}
output_config: {effort: "max"}
```

Because the cleanup agent has the lower effort setting, the team can expect it to write less preamble, give shorter confirmations, and consolidate its work into fewer tool calls than it would at `max`.